Someone who wants their business contact details removed, who objects to their processing, or who wishes to opt out has two routes with the vendor behind one Claude connector. One is the site https://privacycockpit.leadfeeder.com/, and the other is an email to privacy@leadfeeder.com. Further details are published in a Privacy Center at https://www.leadfeeder.com/privacy/privacy-center/. These channels belong to Leadfeeder, which names them in its Claude marketplace listing.